**What makes it possible to switch off Anthropic Human Review, and who does it? We're starting on EFS with Claude Platform on AWS.**

Accepting the terms for Enterprise Frontier Safeguards (EFS), a beta offering, is what unlocks this. Once the terms are accepted, an Organization Admin is able to turn Anthropic Human Review off. That ability matters for EFS setup on Claude Platform on AWS because EFS requires your own bucket, and customer-owned storage needs Anthropic Human Review to be off. With it off, the job of reviewing Safety Cases falls to people at your organization, so line up those reviewers as part of your planning.